**Q: I've built enough reports to worry about comparing a partial year with a full one. The Zoom plugin's year-over-year example uses matching months, I take it?**

It does. `getYTDComparison()`, in the minutes-calculation guide of the partner-built Zoom plugin (anthropics/knowledge-work-plugins), compares year-to-date Zoom Video SDK participant-minutes (summed participant durations) with the same period of the previous year, January through the current month.

```javascript
const yearOverYearChange = lastYearTotal > 0
  ? ((currentYTD.ytdTotals.totalParticipantMinutes - lastYearTotal) / lastYearTotal * 100)
  : null;
```

The change is reported as a percentage with one decimal. If the prior-year total is zero, the function returns `'N/A (no prior year data)'` in place of a number. One detail: last year's figure includes the whole of the current month.